**Keeping a prompt on a connector tool while in Auto mode**

Someone working in Claude Desktop's Auto permission mode may still want Claude to check in each time it uses a particular tool from one of the organization's connectors. Third-party (3P) deployments in which Auto mode is available gained a way to get that on 2026-12-31, in v20.12914.0. Claude's request then comes ahead of every single use, whether or not Auto mode is active. The option is labeled "Always ask".